**One person left and we're hiring two more mid-month. I figured Claude Team would credit us for the leaver and bill the new people next cycle, right?**

Neither part works that way. Removing a member from a Claude Team plan doesn't produce a credit or a refund. What you get is an open seat, which you can assign to someone else, such as one of your new hires.

Additions aren't deferred either. When you add members or upgrade seats during the billing cycle, the Team plan charges the prorated amount immediately, without waiting for the next cycle to begin.